`--format-error` and `--transform-error` do for error responses what `--format` and `--transform` do for other responses in the Anthropic CLI (`ant`): the first picks the output format, and the second applies a GJSON path to select part of the error. From `ant` 2.7.0 on, `-r` (`--raw-output`) also removes the quotes from a string that `--transform-error` picked.

```sh
ant beta:agents retrieve --agent-id agent_01... --format-error yaml
```